Before writing code that labels claude.ai projects for cost reporting, run through a short check. Does your Claude Enterprise organization have access to the feature? Has an organization owner created a category, called a tag key, such as `team`? Do you hold an Enterprise Admin API key carrying the right scopes? Will your requests include the beta header `ce-project-tags-2026-10-09`? Four yes answers mean that you are ready to set project tags through the Admin API.